**Reference Briefing: The Tools in the Meko Plugin**

Meko, a plugin in the Claude marketplace that stores shared context for AI agents and humans, lists 23 tools. Agents reach Meko through a remote MCP (Model Context Protocol) endpoint, so any MCP-capable agent can use it. The listing names Claude, Cursor, Codex and other AI chat apps with MCP. By name prefix, the tools fall into three families and a group of four others.

**Memory.** The largest family has eight tools:

```
memory_add
memory_search
memory_get_all
memory_get_by_id
memory_update
memory_promote
memory_delete_by_id
memory_delete_all
```

**Conversations.** Six tools share the conversation prefix:

```
conversation_create
conversation_add_message
conversation_get
conversation_list
conversation_update
conversation_delete
```

**Datapacks.** Five tools carry the datapack prefix:

```
datapack_create
datapack_describe
datapack_list
datapack_update
datapack_delete
```

**Other tools.** The remaining four belong to none of those families:

```
artifact_get
artifact_put
knowledgebase_search
track_token_usage
```

Several naming patterns help in telling the families apart. All three have an update tool: `memory_update`, `conversation_update` and `datapack_update`. The conversation and datapack families each have a create tool, a list tool and a single delete tool. The memory family is named differently. It has `memory_add` where the others have a create tool, `memory_get_all` where the others have a list tool, and two delete tools, `memory_delete_by_id` and `memory_delete_all`. Only the datapack family has a describe tool, and only the memory family has a promote tool. The word "search" appears in two names, `memory_search` and `knowledgebase_search`.